Through the Compliance API, a Claude Enterprise organization can retrieve six kinds of data: activity, chats, files, projects, session transcripts, and users. The purpose of that retrieval is audit and export. Your side calls Anthropic's API to get the data, and it does so after the fact. Allowing or denying a request in real time is the role of a separate feature, Inference hooks.